To save effort, the platform engineer at a food-delivery startup drafts a wildcard that would let a whole cluster namespace call the Claude API, although only the menu translator needs access. The workloads get their identities from Idira Secure Workload Access (SWA).

A Workload Identity Federation rule decides which SPIFFE IDs, the identities that SWA assigns, can exchange their tokens for Anthropic access tokens. Keep it narrow by putting the translator's full SPIFFE ID in `subject_prefix`:

```json
"match": {
  "subject_prefix": "spiffe://prod.example.com/k8s-nodegroup/ns/menus/sa/translator",
  "audience": "https://api.anthropic.com"
}
```

This value follows SWA's default Kubernetes template, `spiffe://<trust-domain>/<node-group>/ns/<namespace>/sa/<service-account>`. A `*` in `subject_prefix` is appropriate only when part of the SPIFFE ID changes, and the convenience of covering several services is a different matter.